"Email updates from Anthropic" is an organization setting on Claude Enterprise plans. It decides whether Anthropic sends the organization's members emails that help them get more from Claude, covering new features, tips, and occasional offers. The setting is on by default. An Owner or Primary Owner can switch it off to stop those emails and can switch it back on later. Not every Enterprise organization has the setting available.